A company that builds on Amazon, Google or Microsoft cloud services has a route to the Claude model that Anthropic reserves for verified organizations. On Amazon the platform is Amazon Bedrock (bedrock-runtime). On Microsoft it is Microsoft Foundry. Google Cloud has two options, Claude Models on Google Cloud (Google managed) and Claude Models on Google Cloud (Anthropic managed). Adding the Claude API brings the total to five platforms that carry Claude Mythos 5.2, for organizations that have been verified.